The cost model for a building-supplies Q&A bot has separate rows for "reusing the cached catalog" and "refreshing the cached catalog," and the developer has guessed a different rate for each.

One rate covers both. On Claude Fable 5.2 and Claude Mythos 5.2, cache hits and cache refreshes are both cache reads, priced at $0.20 USD per million tokens. That is 0.025 times the $8 base input price. Reading a cached 500,000-token catalog once costs $0.10 on Claude Fable 5.2, compared with $4.00 for the same tokens at the base rate.

Claude Fable 5.1 and Claude Mythos 5.1 use the same 0.025 multiplier, applied to their own $10 base input price. The price of a cache read differs by model, so the $0.20 figure shouldn't be copied to rows for other models.